The `-generate-config-out` flag of `terraform plan` produces a resource block for an object named in an `import` block, so you don't start from an empty file. With the Anthropic Terraform provider, run it once the `import` block is in place:

```bash
terraform plan -generate-config-out=generated.tf
```

The output has gaps. Secrets and skill files can't be imported, and URLs come out as `null`. Edit `generated.tf` to add those values, run `terraform plan` to check what you have, and run `terraform apply`, which finishes the import.